**How Anthropic measured Claude Opus 4.6 on finance work**

When Anthropic presented Claude Opus 4.6 to finance teams on February 5, 2026, it divided the work into research, analysis, and creation, and claimed that the model was best in class at all three. Different evaluations supported each part of the claim.

For research, Anthropic cited improvements on BrowseComp and DeepSearchQA. Both benchmarks test whether a model can extract specific information from large, unstructured data sources.

The analysis evidence came from two Vals AI benchmarks. Finance Agent, an external benchmark, evaluates models on research of public companies' SEC filings. Anthropic reported that Claude Opus 4.6 was state-of-the-art there at 60.7%, a 5.47% improvement from Claude Opus 4.5. It also reported a state-of-the-art 76.0% on TaxEval.

Creation is measured with GDPval-AA, which covers complex knowledge work, together with Anthropic's internal Real-World Finance evaluation. The latter contains about 50 investment and financial analysis use cases involving the generation and review of spreadsheets, slide decks, and word documents. These are tasks that analysts commonly perform in investment banking, private equity, public investing, and corporate finance. The evaluation tests a combination of code execution and tool use agentic harnesses. Its scoring combines rubrics and preferences that gauge finance domain knowledge, task completeness and accuracy, and presentation quality. On this evaluation, Anthropic reported a gain of over 23 percentage points for Claude Opus 4.6 against Claude Sonnet 4.5, its state-of-the-art model a few months before.

Anthropic also said that structured outputs such as spreadsheets and presentations came out right more often on the first pass with Claude Opus 4.6. It illustrated this with side-by-side first-pass outputs from Opus 4.5 and Opus 4.6 on a commercial due diligence task evaluating a potential acquisition, work that it said would typically take a senior analyst two to three weeks.